**I answered the pending call, then raised the budget a minute later, and my scripts were gone. Wrong order?**

Yes. When a Claude Managed Agents session with async tools reaches its budget, raise or remove the budget before any open call on the scripts' thread gets a result. For a call that waits on you, that means changing the budget first and answering second.

Otherwise the server ends two kinds of script (the agent starts scripts to make tool calls): one that makes another call after its first budget error, and any that the server had paused because the agent has a lot of unread output. A thread where only MCP Tasks run is handled differently, since the server cancels those tasks and ends their scripts.